Validation is the safeguard that the Claude Cookbook's orchestrator-workers implementation (Python, December 19, 2024) applies to worker output. In this pattern an orchestrator LLM splits a task into subtasks and worker LLMs complete them, but a worker may send back an empty or malformed response. The validation step catches such worker failures and handles them. The recipe counts this among the pattern's benefits and names it error resilience.